`BetaManagedAgentsSessionStatusIdleEvent` tells a C# client that a Claude Managed Agents session (beta) has gone idle. It makes no promise about the file listing. Files that the agent wrote to `/mnt/session/outputs/` can take a few seconds to show up in `client.Beta.Files.List`, so a listing requested immediately after this event may be incomplete. When an expected file isn't there, repeat the call:

```csharp
var files = await client.Beta.Files.List(new() { ScopeID = session.ID, Betas = ["managed-agents-2026-04-01"] });
```